"Yeah, it's 2,900 engineers." That headcount was the answer to a question about whether a very big engineering organization numbered in the thousands. The organization was Spotify's, and the person answering was Niklas Gustavsson, its Chief Architect and VP of Engineering. He was speaking with Anthropic's Boris Cherny, the creator of Claude Code, in an installment of the Office Hours series.